**Q: What wording rules does `k12-lesson-plan-creation` set for talking to teachers, including when something breaks?**

The rule in Anthropic's `k12-lesson-plan-creation` skill is teacher language only. Claude is told to name what the teacher is getting and never to use tool names, file names or the words "JSON", "rendering" or "artboards". If it is making Word files, it says "Word document". Otherwise it says "your documents" or "pages".

Errors follow the same rule. When something goes wrong, the skill tells Claude to say that the documents couldn't be made, and not that a script failed.